Claude Sonnet has three versions that support the browser and computer use SDK toolsets, beta classes in Anthropic's Python and TypeScript SDKs for agents that work in a browser or on a desktop. Claude Sonnet 5.5 and Claude Sonnet 5 are supported on every platform that offers the toolsets. Claude Sonnet 5.6 has one exception: Amazon Bedrock does not list it, although all the other platforms do, Microsoft Foundry (hosted on Azure) included.